Mateo has been asked to help coordinate a Model Context Protocol (MCP) specification release. He has never led one, and his notes still list December 2026 as the next target.

MCP SEP-3398 (Release Cycle Updates, accepted 2026-10-14) gives each cycle a primary and a secondary release manager. The secondary becomes primary for the following release, so the supporting role prepares a manager to lead. Naming who is responsible for each overlapping cycle also avoids an ambiguous handoff. Only the first primary need not have served as secondary beforehand.

Mateo's date needs updating too. SEP-3398 proposes moving the December 2026 target to March 30, 2027, subject to confirmation in the transition calendar. The move creates time to introduce the calendar and readiness milestones, and it credits planning already performed: the first cycle uses the planning completed in August 2026.